**I manage an operations team and I'm trying to work out where Claude's file creation would save us time. Which kinds of tasks should I look for?**

Look for five kinds of work:

1. **Combining data from multiple sources**, such as different PDFs, websites and spreadsheets that someone now merges by hand.
2. **Transforming content between formats**, such as a text document into slides or a PDF into a spreadsheet.
3. **Repetitive calculations or formulas**, where someone rebuilds the same financial model structure or data analysis framework from scratch each time.
4. **Creating multiple related documents**, such as a report, presentation and spreadsheet that tell the same story with consistent data.
5. **Standardizing inconsistent information**, which covers cleaning data in different formats, merging duplicate entries and normalizing naming conventions.